Three kinds of information about listeners (event-driven TypeScript scripts) move over WebSocket in the email-agent demo from anthropics/claude-agent-sdk-demos, and the Listeners specification gives each its own message type. Reporting that a listener was triggered uses `listener_notification`. Telling clients which listeners are active uses `listeners_update`. Turning a listener on or off is a request that the client sends to the server, and its type is `listener_toggle`.